A volunteer treasurer asks Claude to fetch statements from her club's membership site. Last week, on a different site, a box appeared in Claude Desktop where she could enter her password. This time Claude reaches the login page and no box shows up. She considers pasting the password into the conversation to keep things moving.

She shouldn't. The box was the secure sign-in form used with Claude in Chrome, the browser extension, and that form isn't available on every site. When it doesn't appear, the right move is to go to the Chrome tab and sign in on the site herself. The password should not be typed into the chat. The form also depends on Claude Desktop being open on macOS or Windows, and some organizations, including those that have enabled HIPAA, don't have it.